A meeting notes product retries refused requests on a second Claude model. Every retry returns a good summary and no errors appear, yet spending on cache writes is higher than the developer planned. Her monitoring only watches for failed requests.

She uses fallback credit, a Claude Platform beta enabled with the header `fallback-credit-2026-07-01`, in which a credit token from the refusal gets previously cached tokens billed at the fallback model's cache read price. Her retries are best-effort retries, which succeed at the normal price when the token fails. A successful response therefore doesn't show that the credit applied.

The field to log on each retry response is:

```
usage.fallback_credit.status.reason
```

It lets her find why the token failed. Checking those logs regularly matters for spend, because a retry that was served at the normal price is never credited later, and only future retries benefit from a fix.